Last year, a Windows administrator at an insurance broker deployed Claude Code policy through the `HKLM` registry. Now she wants to describe internal services to Claude's safety review in Claude Desktop on 3P, and her plan is to drop a fresh settings file beside the existing policy so that she doesn't have to touch it.

The plan would cause trouble. The entries she wants go in an `autoMode` block, the Claude Code setting that tunes the Auto mode classifier, which blocks actions it judges risky. By default, Claude Code reads most keys from one managed source, so a second source is either ignored or hides the first.

If a device already has a Claude Code managed-settings file, profile, or `HKLM` registry policy, the `autoMode` block should be added to that one. In her case, it goes into the existing registry policy.